**Time to first token and uncached input**

Time to first token (TTFT) is the wait before the first token of a Claude API response arrives. Every uncached input token adds to it, and the addition happens on every call that sends that token. An unused block of instructions that is sent uncached with each request therefore lengthens TTFT repeatedly, not once. A prompt cache read, by contrast, skips reprocessing the cached prefix, which lowers TTFT on each call that reads it.